Marketing-sourced revenue and marketing-influenced revenue are kept apart in the performance-report skill of the marketing plugin in Anthropic's knowledge-work-plugins repository. The first is revenue from marketing-originated deals and shows marketing's direct contribution. The second is revenue from deals that marketing touched and shows broader marketing impact. Both are listed under the skill's overall marketing/pipeline metrics.